An edtech company sends per-school user profile IDs on its Claude requests to Amazon Bedrock, and needs Anthropic to recognize its AWS account. The developer doesn't know who on the team can begin or where.

The link is started by an admin or owner of the Anthropic organization that creates the user profiles. That person opens the Verification Portal at `portal.anthropic.com`, goes to **Linked accounts**, and starts linking. Google Cloud projects on Claude Models on Google Cloud (Google managed) begin the same way.

The entry point changes if the organization is on Claude Platform on AWS. The person signs in to the Claude Console from AWS with the **Admin** role, opens the Grants or Programs page at `https://platform.claude.com/settings/grants`, and clicks **Open Verification Portal**. An AWS account meant to get Enterprise Frontier Safeguards or zero data retention starts its link from AWS instead.